# Design note: an environment inventory on Google Cloud (Anthropic managed)

**Goal.** Produce a table with one row per environment, built from the beta List Environments method (`GET /v1/environments`) on Google Cloud (Anthropic managed).

**Request.** On this platform the project and workspace are path segments, the location segment is `global`, and the method's path follows `/invoke`. Authentication is a bearer token printed by `gcloud`:

```bash
curl https://claude.googleapis.com/v1/projects/$ANTHROPIC_GOOGLE_CLOUD_PROJECT/locations/global/workspaces/$ANTHROPIC_GOOGLE_CLOUD_WORKSPACE_ID/invoke/v1/environments \
    -H 'anthropic-version: 2026-10-21' \
    -H 'anthropic-beta: managed-agents-2026-04-01' \
    -H "Authorization: Bearer $(gcloud auth application-default print-access-token)"
```

**Identity columns.** The layout follows the method's sample response. Its environment object has an `id` such as `env_011CZkZ9X2dpNyB7HsEFoRfW`, along with `name`, `description`, `metadata`, `created_at`, `updated_at`, `archived_at` (null in the sample), `scope` (`"organization"`), `type` (`"environment"`) and `config`.

**Network columns.** These come from `config.networking`. The sample sets `allow_mcp_servers` to false and `allow_package_managers` to true, and its `allowed_hosts` list contains `api.example.com`.

**Package columns.** `config.packages` keeps one array per package manager, so the table gets six columns: `apt`, `cargo`, `gem`, `go`, `npm` and `pip`. In the sample, `pip` lists `pandas` and `numpy`, and the other five arrays are empty.

**Handling `type`.** The key `type` occurs at four levels of the sample object, so each column header should use the full path:

| Path | Sample value |
|---|---|
| `type` | `"environment"` |
| `config.type` | `"cloud"` |
| `config.networking.type` | `"limited"` |
| `config.packages.type` | `"packages"` |

Code that loops over `config.packages` to gather package arrays has to skip the `type` key, since its value is a string and not a list.